Finding out who made a Security posture attestation through the Compliance API depends on two things. The endpoint has to return that detail for the organization, and the Enterprise Admin API key has to carry suitable scopes. Either the two Compliance API scopes `read:compliance_user_data` and `read:compliance_org_data` are both present, or the key has the read-only audit scope, `read:org_audit`.